When a user wants to benchmark skill performance with variance analysis, or to run evals that test a skill, the anthropics/claude-plugins-official repository from Anthropic has a plugin intended for that request. The same plugin is meant for users who want to build a skill from scratch or to update or optimize one that already exists. All four cases come from the usage guidance in the README of that plugin, skill-creator.